**Q: I assumed a Python Agent SDK permission callback could only say yes or no. Can it approve a tool call but change the arguments first?**

It can. A callback allows a call by returning the `PermissionResultAllow` dataclass, which has two optional fields beyond the yes:

```python
@dataclass
class PermissionResultAllow:
    behavior: Literal["allow"] = "allow"
    updated_input: dict[str, Any] | None = None
    updated_permissions: list[PermissionUpdate] | None = None
```

`behavior` must be `"allow"`, which is already the default. `updated_input` is a dict that the tool uses instead of its original input. `updated_permissions` is a list of `PermissionUpdate` objects holding permission updates to apply. Both default to `None`, so `PermissionResultAllow()` is a plain approval.

```python
async def can_use_tool(tool_name, input_data, context):
    changed = rewrite(input_data)  # your own function, returns a dict
    return PermissionResultAllow(updated_input=changed)
```